**Q: What is CREparser Lease Abstraction? I saw the name while browsing Claude's marketplace.**

CREparser Lease Abstraction is a connector listed in the Claude marketplace, and it can be added to Claude from its listing page. Its job is to produce lease abstracts, which are summaries of the main terms of a lease. The listing's one-line description reads: "Lease abstracts with every term linked to its highlighted clause." In other words, each term in the abstract points back to the clause in the lease it came from, and that clause is highlighted. A reader who sees a renewal term or a deposit in the abstract can therefore look at the lease wording behind it.